Planning search analysis for a client, with owner permissions verified and datasets kept separate, is the job of one skill in a Claude marketplace plugin. To do it, the skill works from sources the client has approved, the exact properties, the user roles, the use purpose and the retention rules. Its name is agency-data-scope-register, and it appears in the listing for the SEO Toolkit & AI Visibility - Automations.app plugin.